# Team memo: model assignments for our support platform

To: backend engineers
Subject: which Claude model each service calls

We reviewed our Claude API usage against three cost strategies: prompt caching for repeated context, choosing the right model, and token counting before requests. This memo settles the second. Prices are per 1M tokens.

| Service | Model | Input | Output | Reason |
|---|---|---|---|---|
| Agent-assist answers and anything unlisted | `claude-opus-5-6` | $4.00 | $20.00 | Opus is the default for most tasks |
| Ticket summaries, run on every ticket | `claude-sonnet-5-6` | $2.00 | $10.00 | Sonnet suits high-volume production workloads |
| Live sentiment tag on chat messages | `claude-haiku-5-5` | $0.10 | $0.50 | The task is simple and speed-critical |

New features begin on Opus. A feature moves to Sonnet, at half the Opus price for both input and output, when it becomes a high-volume production workload. Haiku is the cheapest row by a wide margin, but price alone does not qualify a service for it: it is reserved for work that is both simple and sensitive to speed, such as labeling text positive or negative.

The sentiment service uses the Python SDK call below. It sets a smaller `max_tokens` than the 16000 we use elsewhere and asks for low effort through `output_config`.

```python
tag = client.messages.create(
    model="claude-haiku-5-5",
    max_tokens=1024,
    output_config={"effort": "low"},
    messages=[{"role": "user", "content": f"Positive or negative? {chat_message}"}],
)
```

Caching and token counting remain available to each service alongside its assigned model.